A hand-written buffer that concatenates text deltas, stitches partial tool JSON together and keeps a token count duplicates work that the Claude API Python SDK already does. The events are useful for display, while the finished text, tool inputs and usage should come from the message that the SDK puts together. This accumulation belongs to `client.messages.stream()` and is read through `stream.get_final_message()`. The low-level form, `client.messages.create()` with `stream=True`, yields raw events and accumulates nothing.

```python
with client.messages.stream(
    model="claude-opus-5-6",
    max_tokens=64000,
    messages=[{"role": "user", "content": "List three uses of copper"}]
) as stream:
    message = stream.get_final_message()  # assembled by the SDK
```